A freelance bookkeeper with a Mac and a Claude Pro plan wanted Claude to operate her desktop programs without her having to step away from the keyboard. She wondered whether anything like that existed yet.

It does. On September 2, 2026, Anthropic announced Background mode for computer use, the feature through which Claude operates apps on a computer. Background mode is in beta on Pro and Max plans. With it, Claude can use apps on a Mac in the background, in both Claude Cowork and Claude Code. Her Pro plan qualifies, so she can use it from either product in the Claude Desktop app on macOS, keeping in mind that it is a beta release.